**Disclosure risk from review results**

A live vulnerability can be disclosed by the output of a security review when that review runs in a public repository. Anthropic states this caution about the pull request review feature of the Claude Security plugin, a beta capability for Claude Code that operates through the plugin's GitHub Action. In Anthropic's words, "In a public repository, its results can disclose a live vulnerability."